Before handing over three of her essays to teach an AI tool her style, a travel columnist pauses to ask what happens to them. The tool is Idiolect, a plugin in the Claude marketplace that makes Claude write in a user's real voice, and it needs real writing to work from.

The Idiolect listing addresses her question in one sentence: "Your writing samples stay private." Writing samples are the few things that a user has actually written and supplies when capturing a voice. Idiolect uses them to build a portable profile of how that person writes. The privacy statement is the listing's own claim, and for the columnist it would apply to the three essays. If she accepts it, she captures her voice once, a step that is free.